The harness reminder is a short system message that prompts Claude Fable 5.2 to speak up after several consecutive tool-calling steps have shown the user nothing. The harness appends it after the latest tool results as a turn-scoped system message (beta), which works only on platforms that support mid-conversation system messages:

```text
The user hasn't heard from you in a while: say in a few words what you're doing, then continue.
```

On Anthropic's multi-turn coding tasks, it roughly halved the longest silent stretch, and tokens and time did not noticeably increase.